An analyst inherits an overnight processing job spread across hundreds of files. Nobody can tell her where it starts, what it calls or how the input records become the morning report.

Anthropic's article on COBOL modernization describes a first phase, automated exploration and discovery, that targets this gap. AI begins by reading the entire COBOL codebase and mapping its structure. It identifies program entry points, traces execution paths through called subroutines, maps data flows between modules, and documents dependencies that span hundreds of files. Workflow documentation comes out of the same analysis: by tracing how data moves from input to output, AI can produce diagrams and written descriptions of processing pipelines that, in Anthropic's words, "nobody remembers building but everyone depends on."